"Do I have to recreate it?" asks a gym chain's engineer, whose class-scheduling plugin has been in a `manual` marketplace for a year and now needs automated releases.

He doesn't. A release pipeline on the Plugins API (Claude Enterprise only) has a one-time setup of four steps:

1. Find the marketplace.
2. Create the plugin.
3. Check the content scan of the version to serve.
4. Pin the plugin, which fixes the version that members get and cannot be undone.

Steps repeated for each build follow. Only a new plugin begins at step 1. An existing plugin in a `manual` marketplace begins at step 3, whether it is pinned or not. Before that, he lists its history with `GET /v1/organizations/plugins/{plugin_id}/versions`, decides which version should be served, and saves that ID.